Deduplication by on-chain identifier is how Tres Finance handles transactions that it collects more than once. Because of it, a user who runs data collection a second time for a wallet that was already collected takes a safe action. The repeatable operation is the commit, which the `tres-data-collection-commit` skill of the TRES Finance plugin for Claude Code starts through the `triggerCommit` mutation.